"Skeptic reviewers" are the two reviewers that verify the dependency map in Step 1 of the Claude Code Migration Kit. The dependency-map prompt has them work in parallel, each in a separate context and on a sample disjoint from the other's. They run on the reviewer model named in the Model plan. If they inherit the session's default model instead, the prompt treats that as a deviation, and it must be logged.